**Prototype works: I stream a Claude Managed Agents session and match `agent.custom_tool_use`. We're adding an MCP tool and going live. What breaks?**

Two things are missing. A loop that matches only `agent.custom_tool_use` never answers confirmations for built-in or MCP tools. Those calls arrive as `agent.tool_use` and `agent.mcp_tool_use` events, and any whose `evaluated_permission` is `ask` needs a `user.tool_confirmation` from you.

The loop also has no handling for dropped streams or restarts. A stream in Claude Managed Agents (beta) delivers only the events emitted after it opens, so simply opening a new one doesn't replay what you missed.

For production in Python, TypeScript, or Go, consider the SDK's tool runners, which reconnect for you. The alternative is to write the reconnection logic in your own code.